Picture a Ruby worker that has been calling the Claude API successfully and then begins to fail on authentication. If its credentials come from `ant auth login`, check for an expired access token, since the Anthropic Ruby SDK leaves renewal of that token to you. Run `ant auth print-credentials --access-token > /dev/null` to renew it. The worker's next request through the SDK uses the fresh token, with no need to restart the process.